**Q: A colleague told me Bain is now one of Anthropic's official partners, and at the highest level. Is that right?**

Your colleague is right. Bain & Company joined the Claude Partner Network as a Global Premier partner, a move announced on August 25, 2026. Global Premier is the network's top tier, and it requires 1,000 certified practitioners. The news came as part of a broader global partnership between Bain and Anthropic, aimed at helping enterprises move from AI experiments to deployments that produce measurable business results.